**My validator passed `../../outside.txt`**

*I check every tool input against its schema before running it. In a test, my file-writing tool for the Claude API still accepted a path outside the repo. What did I miss?*

Schema validation and path validation are different checks. A schema of `{"type": "string"}` confirms that `path` is a string and says nothing about where it points. The value is supplied by the model, which makes it untrusted output. Confine it to a project root before any write. In Python:

```python
from pathlib import Path

ROOT = Path.cwd().resolve()

def confine(path):
    target = (ROOT / path).resolve()
    if not target.is_relative_to(ROOT):
        raise PermissionError("path is outside the project root")
    return target
```

Keep the schema check too. With `eager_input_streaming` enabled, the server no longer validates tool input, so both checks belong in your code.